Most of Yuki's terminal work on a bird-identification app happens in one Claude workspace, with an occasional test in a second. Her personal API key is scoped to the organization, so the `ant` CLI has to be told which workspace to run each command in. There are two ways to tell it.

On ordinary days she exports a variable that `ant` reads automatically:

```bash
export ANTHROPIC_WORKSPACE_ID=wrkspc_01...
```

In a shell where she hasn't exported it, she puts the workspace on the command itself:

```bash
ant messages create \
  --workspace-id wrkspc_01... \
  --model claude-opus-5-6 \
  --max-tokens 1024 \
  --message '{role: user, content: "Hello, Claude"}'
```

Both forms take a `wrkspc_...` ID, and both apply equally to service account keys scoped to the organization.